**How specific does the security part get in Anthropic's sample REST API prompt for Claude Code?**

Quite specific. The sample prompt in the guide "Scaling agentic coding across your organization" uses concrete numbers and rules. Passwords need a minimum of 8 characters, with uppercase, lowercase, a number and a special character. Rate limiting allows 5 login attempts per 15 minutes per IP. JWT tokens, the tokens used for authentication, expire after 1 hour, while refresh tokens expire after 7 days.

Three further items round out the list: input sanitization against XSS (cross-site scripting) and SQL injection, CORS configuration for frontend integration, and request logging for security auditing.